A ticketing platform runs one agent session per event to build seating charts. To keep its database keys short, the developer strips the leading letters from each session ID. When she later asks for an event's files using the trimmed key, the value doesn't pass validation.

In Claude Managed Agents (beta), the Files API list filter for a session is `scope_id`, sent over REST as the query parameter `?scope_id=<session_id>`. Its value must be the session ID that `sessions.create()` returned, passed verbatim, such as `sesn_011CZx...`. The API validates the prefix, so the ID has to be stored whole.

In the TypeScript SDK:

```ts
for await (const f of client.beta.files.list({
  scope_id: session.id, // unmodified, prefix included
  betas: ["managed-agents-2026-04-01"],
})) {
  console.log(f.filename);
}
```

The `betas` entry is also required whenever the list is filtered by `scope_id`.